**Serializers that emit empty fields**

Some JSON serializers write every declared property, filling unset ones with `null`. That habit causes a 400 when a client sends a follow-up turn to a conversation the Claude Messages API is holding, if the body ends up with this:

```json
"tools": null
```

A `system` key fails the same way, whatever its value. Strip both keys entirely from follow-up turns, and send them only when opening the conversation or rebuilding it from the full history. In the terms of message threads (beta), they belong on create requests, replays included, and never on continue requests.